**Tracking permission ceilings on plugin CLIs through the Compliance API**

An admin can set a permission ceiling for an individual op of a plugin CLI, or clear one, and either action is logged in the Claude Compliance API activity feed (`GET /v1/compliance/activities`). The entry names the op in `op_name`; a value of `'*'` there means the change concerned the per-CLI default. It also identifies the CLI by its manifest-declared name in `cli_name`, and the plugin by `plugin_id`, `plugin_name` and the owning `marketplace_id`. These entries have the type `cli_plugin_exec_policy_updated`.